**Clause-by-clause review of a Claude Managed Agents config**

A clause-by-clause review compares a job description with its Claude Managed Agents config before the first run. Five things must hold:

- Each verb maps to an enabled tool or MCP server.
- Each MCP server and repo mount has its credential.
- Each external host is reachable under the environment's networking setting.
- Each file, repo or dataset that the job references is mounted.
- "Done" is checkable.

Resolve any gap before running the config.